**Adding a spending limit to a session already in progress**

A Claude Managed Agents session that began without a limit cannot be given one afterward, so the decision belongs at creation time. Even then, expect some overshoot if async tools are on. Reaching the limit prevents new calls, but scripts already open may proceed with their open calls, and allowing a pending call still runs it, which can carry the list cost beyond the cap. The setting in question is `budget`.